# Troubleshooting the Claude Code Discord Plugin

The Discord plugin connects a Discord bot to Claude Code through an MCP server. Several symptoms trace back to specific settings and limits.

**The bot doesn't answer your first DM.** Pairing works by DMing the bot while Claude Code is running, receiving a pairing code, and entering `/discord:access pair <code>` in the Claude Code session, after which the next DM reaches the assistant. When the bot doesn't respond, confirm that the session is running with `--channels`.

**Messages arrive with empty content.** This happens when Message Content Intent is off. Enable it in the Discord Developer Portal, on the Bot page under Privileged Gateway Intents.

**The token is no longer visible.** The token produced by Reset Token on the Bot page is shown only once, so it has to be copied when it appears.

**An edit doesn't work.** The `edit_message` tool acts only on messages that the bot itself sent earlier. It is useful for replacing a "working…" note with the result.

**A custom emoji needs special handling.** The `react` tool accepts Unicode emoji directly on any message by ID, but a custom emoji must be written in the `<:name:id>` form.

**The assistant can't search for a message.** Discord's search API isn't exposed to bots, so `fetch_messages` is the only way to look back. It pulls a channel's recent history, oldest first, with at most 100 messages per call. Each line carries the message ID, usable in the `reply_to` parameter of the `reply` tool, and messages with attachments are marked `+Natt`.